Tomás, a security analyst at an online retailer, wants an alert whenever an admin loosens what a plugin's command-line tool may do. His first draft treats every empty value as "blocked" and produces misleading alerts.

The record he needs is the Compliance API's `cli_plugin_exec_policy_updated` activity, returned by `GET /v1/compliance/activities` when an admin sets or clears the permission ceiling for an op (operation) of a plugin CLI. It carries two values. `max_permission` is the new ceiling, and `previous_max_permission` is the one the op had before. Each can be 'allow', 'ask' or 'blocked'.

Null has a different meaning in each field. A null `max_permission` says the policy was cleared. A null `previous_max_permission` says no policy existed for that op before. Tomás compares the pair, so that 'blocked' followed by 'allow' raises an alert, and he reports cleared policies as their own category.